Halfway through an afternoon of refactoring, Priyanka, a freelance mobile developer, sees Anthropic's terminal coding assistant do something that looks broken. She wants to tell the people who make it while the details are fresh.

Claude Code offers two ways to report a bug. The first works without leaving the tool. Inside Claude Code, she enters the command:

```
/bug
```

This reports the issue directly from within Claude Code. The second way is to file a GitHub issue in the anthropics/claude-code repository, at https://github.com/anthropics/claude-code/issues.

Anthropic says in that repository's README that it welcomes feedback, and it lists both routes as options. The README also notes that user feedback submitted via the `/bug` command is part of the feedback Anthropic collects when people use Claude Code. Since Priyanka is already in a session, `/bug` is the route closest to hand.